Near the end of the month, a consultant at an agency wants to know how many dollars of his allowance he has used before he starts a large refactor. His company routes Claude Code through the Claude apps gateway, which has a spend limit.

Claude Code 2.1.284 added dollar amounts to the gateway spend limit in two places: the `/usage` command and the status line. The text looks like "$271.40 / $500.00 spent this month". There is a condition: the amounts appear only when the gateway runs version 2.1.284 or later, so if he sees no dollars, the gateway's version is worth checking.

For anyone who builds on the status line data, the `rate_limits.spend_limit` entry also gained three fields in that release: `used_usd`, `limit_usd` and `period`.